**`client.organization().workspaces()` in the Anthropic Rust SDK**

Five methods on this accessor cover an organization's workspaces, each with a params type of its own.

| Method | Request | Awaited type |
| --- | --- | --- |
| `create(WorkspaceCreateParams)` | `POST /v1/organizations/workspaces` | `Workspace` |
| `retrieve(WorkspaceRetrieveParams)` | `GET /v1/organizations/workspaces/{workspace_id}` | `Workspace` |
| `update(WorkspaceUpdateParams)` | `POST /v1/organizations/workspaces/{workspace_id}` | `Workspace` |
| `list(WorkspaceListParams)` | `GET /v1/organizations/workspaces` | `Page<Workspace>` |
| `archive(WorkspaceArchiveParams)` | `POST /v1/organizations/workspaces/{workspace_id}/archive` | `Workspace` |

Apart from `list`, which returns a page, every method hands back a single `Workspace`.

```rust
// params: WorkspaceCreateParams; awaiting returns Workspace
client.organization().workspaces().create(params).await
```